**Q: If my connection drops while a Claude Managed Agents job is running, I lose the work and have to start over, don't I?**

No. Claude Managed Agents provides long-running sessions that operate autonomously for hours, and Anthropic states that their progress and outputs persist even through disconnections. A dropped connection therefore doesn't wipe out what the session has produced. These sessions are one of the things Anthropic lists as included in Managed Agents. Another is production-grade agents, for which secure sandboxing, authentication and tool execution are handled for the developer instead of being built by hand.